An apprentice sysadmin reads a tunnel's Compose file and gets stuck on two lines. How can one container reach another at `localhost`, and why does the token variable have no value? The file comes from `/create-docker-mcp-tunnel` in the mcp-tunnels plugin, and the lines belong to cloudflared, the agent that connects outbound to the Anthropic MCP tunnel edge:

```yaml
    command: tunnel --no-autoupdate run --url http://localhost:8080
    environment:
      - TUNNEL_TOKEN
    network_mode: "service:mcp-proxy"
```

The setting `network_mode: "service:mcp-proxy"` makes cloudflared share the network namespace of the mcp-proxy container, which is why `localhost:8080` reaches the proxy.

`TUNNEL_TOKEN` is listed under `environment` with no value so that the variable passes through from `.env`, the credentials file that Compose loads automatically from the deployment directory. The token is the secret that authenticates the outbound tunnel connection, and the user pastes it into `.env` personally.